**Q: I've just started using the regulatory-legal plugin from claude-for-legal, and I see that the matter command has a handful of options. What does each one do?**

The matter-workspace skill has five subcommands, each typed after `/regulatory-legal:matter-workspace`. A matter is one client or engagement, and a slug is its short name.

- `new <slug>` creates a matter workspace, runs a short intake and writes `matter.md`.
- `list` prints a table of matters with their status and a flag for the active one.
- `switch <slug>` sets the active matter.
- `close <slug>` archives a matter.
- `none` detaches from any active matter, so that work happens at practice level only.

Opening a workspace for an engagement looks like this:

```
/regulatory-legal:matter-workspace new acme-msa-2026
```